**Q: We run several Claude models and I'm planning engineering work. Is there one place showing how long each will be around? Haiku 4.5 is the one I care about most.**

Use the Model deprecations page in the Claude Platform documentation, at https://platform.claude.com/docs/en/about-claude/model-deprecations. It covers every Claude model, with each one's lifecycle status and retirement commitments.

Claude Haiku 4.5, released October 15, 2025, carries the status Active (legacy). Its retirement commitment is "not sooner than October 15, 2026". Read that date as the earliest point at which retirement can happen, and not as an announced shutdown day. For your plan, Anthropic suggests considering a move to Claude Haiku 5.5, the current Haiku model, and provides a migration guide describing what changes between the two.